**What's the exact order of steps for relinking a customer whose connection has a refresh token?**

In Claude Platform OAuth Linked billing (beta), it takes three steps:

1. Check the customer's user profile. If it reads **Linked**, unlink the customer.
2. Send the customer to approve your app again. Use their existing user profile and the same scope as before, which includes `offline_access`, the scope that gives a connection its refresh token.
3. Save the new `connection_id` and the new OAuth tokens, replacing the ones you stored earlier.

The profile then reads **Linked** again. Billing through the connection is down from the unlink until the new code exchange succeeds, so arrange timing with the customer beforehand.